# Troubleshooting: a vault MCP OAuth credential validates as "invalid"

**Symptom.** A call to the Claude API's beta Managed Agents endpoint `POST /v1/vaults/{vault_id}/credentials/{credential_id}/mcp_oauth_validate` returns a top-level `status` of `"invalid"`.

**Possible causes.** Either the live probe got through to the MCP server and was refused, or the vault has no access token stored for this credential. If a refresh was tried, it didn't bring the credential back.

**Check 1: `mcp_probe`.** This object describes the probe step that failed. Its `method` names the MCP method involved, such as `initialize` or `tools/list`. The whole object is `null` in two situations: the probe succeeded, or there was no access token to test.

**Check 2: `mcp_probe.http_response`.** When the MCP server sent back an HTTP error, it is captured here. The value is `null` when the server returned none for the failing step, as happens after a timeout or a DNS or TLS failure.

**Check 3: `refresh`.** On a 401, a refresh-token exchange may be attempted, and this object describes it. A null `refresh` means that no refresh was attempted. Its own `http_response` holds the token endpoint's error and is filled in only when the refresh `status` is `failed`.

**Reading a captured response.** Both places use the type `BetaManagedAgentsRefreshHTTPResponse`, which has four fields:

- `status_code`: the HTTP status code.
- `content_type`: the value of the `Content-Type` header.
- `body`: the response body, with sensitive values scrubbed.
- `body_truncated`: whether `body` was cut short.

Look at `body_truncated` before treating `body` as the complete message.

**Resolution.** For an `"invalid"` credential, the usual fix is for the end user to authorize again.